A developer on a mobile game's player-support team has a GitHub Actions workflow that updates Claude agents on every push to `main`, then pushes a state file back. She worries that the push will restart the workflow or collide with a teammate's merge.

The state file is `claude-lock.json`, the lockfile written by the `ant` CLI command `ant apply --yes .` (version 1.30.0 or later). Ignoring its path prevents retriggering:

```yaml
on:
  push:
    branches: [main]
    paths-ignore: [claude-lock.json]
```

The lockfile step, after setting a Git identity, runs:

```bash
git diff --quiet claude-lock.json && exit 0
git commit -am "Update claude-lock.json [skip ci]"
git pull --rebase
git push
```

The first line exits early when nothing changed. `git pull --rebase` comes before `git push` because `main` can move during the apply, and a plain push would then be rejected.